**Q: There's a menu on our site that only opens on mouseover. Claude has an element reference for it. Which browser action can use that?**

`hover` can. In the browser use tool on the Claude API (`browser_toolset_20260801`), `hover` takes `target: Target`, meaning a coordinate or a referenced element, and places the pointer over it without clicking. References are tags such as `[ref_2]` that appear in `read_page` and `find` results. The similar-sounding `mouse_move` is narrower: its `target` is a `CoordinateTarget`, so it moves the pointer to a coordinate and has no way to name an element. Your application executes both calls in its own browser, so the `hover` handler must support two target shapes while the `mouse_move` handler supports one.